**Python SDK: which attributes tell me how much thinking came back and what got discarded?**

Use `response.content` for the first and `response.input_transformations` for the second. Call the beta Messages method of the Claude API with the `thinking-binding-controls-2026-08-01` beta, and set `"drop_block"` so that blocks failing the prefix check (earlier content changed) are dropped and reported. Here `messages` is your conversation so far:

```python
import anthropic

client = anthropic.Anthropic()

response = client.beta.messages.create(
    model="claude-opus-5-6",
    max_tokens=16000,
    thinking={
        "type": "adaptive",
        "block_binding": {"prefix_mismatch_behavior": "drop_block"},
    },
    messages=messages,
    betas=["thinking-binding-controls-2026-08-01"],
)
thinking_blocks = sum(block.type == "thinking" for block in response.content)
entries = response.input_transformations or []
for entry in entries:
    if entry.type == "thinking_dropped":
        print(entry.path, entry.reason)
```

`thinking_blocks` counts the new response's thinking. Each `thinking_dropped` entry gives `path`, the block's place in the request as you sent it, and `reason`, such as `prefix_binding_mismatch`.